**If batch processing is a "free" saving on the Claude API, is there really no downside?**

*Our users do care how long they wait, so I'm a little suspicious.*

Your suspicion is fair. A free win lowers cost without lowering output quality, but the label doesn't cover time. Several Claude API cost levers add latency. Batch processing is the main one, and re-running failures at higher effort is another. When both cost and speed matter, as they do for your waiting users, track seconds beside dollars for the changes you evaluate, so that a saving and the delay it brings show up together. Should response time be your real constraint, use the `latency-optimize` workflow, the sibling of `/claude-api cost-optimize`.